Claude's unified Plugins page, which gathers plugins, skills, and connectors in one place, reaches accounts on a schedule set by plan. Free, Pro, Max, and Ultra plans have it already. Team plans receive it gradually, with the rollout beginning November 30, 2026. Enterprise plans get it in the weeks that follow, and for them it is on by default. The page can be used in two places: Claude on the web and the Claude Desktop app.